Each new signup at a floor-plan design service triggers a fresh download of the same Anthropic file, and on busy mornings the job fails with 429 errors. The service runs Claude on Amazon Bedrock.

The file is the eligibility list for zero data retention (ZDR), and it should be downloaded once for each version, not once for each end customer (client company). An organization can download up to five times a minute. Past that, the request returns a 429 error, and the job should wait 60 seconds.

These beta list requests (`platform-efs-attestation-2026-11-05`) work only on the Claude API, so a company on a cloud platform sends them from its organization on the Claude API. A company that can't use the API can ask its Anthropic account team for the file, along with the version's ID.